Once the dispatcher and sandbox pods are down, one more component must stop before a self-hosted Claude Managed Agents restore on Kubernetes can rename its databases: the servers. Bring their replica count to zero, then confirm that the server pods are gone within a `90s` timeout.

```bash
kubectl -n cma-server scale deployment/$server --replicas=0
kubectl -n cma-server wait --for=delete pod -l anthropic.com/role=server --timeout=90s
```

Here `$server` is a shell variable holding the name of the server's Deployment.